**Q: In the Zoom plugin's Windows meeting listener, `onMeetingJoined` fires once I'm actually in the meeting, right?**

It doesn't, despite the name. The `MeetingServiceEventListener` template in the Windows Meeting SDK reference of the partner-built Zoom plugin (Anthropic's knowledge-work-plugins repository) calls `onMeetingJoined` on `MEETING_STATUS_CONNECTING`. The callback for being in the meeting is `onInMeetingCallback`, which fires on `MEETING_STATUS_INMEETING`. The third callback, `onMeetingEnded`, fires on both `MEETING_STATUS_FAILED` and `MEETING_STATUS_ENDED`, and the failure branch also logs the `iResult` code that `onMeetingStatusChanged` receives.

```cpp
case MEETING_STATUS_CONNECTING:
    std::cout << "Meeting status: CONNECTING" << std::endl;
    if (onMeetingJoined) onMeetingJoined();
    break;
case MEETING_STATUS_INMEETING:
    std::cout << "Meeting status: IN MEETING" << std::endl;
    if (onInMeetingCallback) onInMeetingCallback();
    break;
case MEETING_STATUS_FAILED:
    std::cerr << "Meeting status: FAILED (code: " << iResult << ")" << std::endl;
    if (onMeetingEnded) onMeetingEnded();
    break;
```